# Review comments: moving a support chat service to Claude Fable 5.2

A pull request moves a Claude API chat service from Claude Opus 5.5 to Claude Fable 5.2. It touches the system prompt and the effort level, which sets how much the model thinks and how many tokens it uses. The reviewer left five comments.

**1. The effort values were copied from the old configuration.** Levels rank identically across Claude models, yet each level can involve a different amount of thinking. Values tuned on Claude Opus 5.5 or Claude Fable 5.1 should be replaced with the results of a fresh effort sweep on Claude Fable 5.2.

**2. The escalation route runs at `max`.** That level exists for measuring the model's ceiling or for the rare task where time and tokens don't matter, and it makes the most sense for open-ended problems such as scientific discovery and mathematics. On Claude Fable 5.2 its turns are slow and use many more tokens than `xhigh`.

**3. The prompt tries to speed up greetings with this line:**

```text
Answer directly without deliberating.
```

Claude Fable 5.2 kept thinking at `medium` and above when Anthropic tested such an instruction, and at `high` and above it thinks before nearly every reply, greetings too. Use lower effort for those turns.

**4. Effort was lowered on one route to shorten replies.** Response length on Claude Fable 5.2 barely depends on effort. Describe the desired length and tone in the prompt.

**5. Future prompt edits would be applied to stored chats.** On Claude Fable 5.2, resuming a conversation after changing `system`, `tools`, or an earlier message can fail the prefix check, and a failed check returns a 400 error. Restrict prompt and tool description edits to new conversations.